A community college runs study groups in a custom browser app. The coordinator wants students to step out whenever they like while the others keep working, and wants the group leader to be able to close the room for everybody at the end.

Both behaviours come from one method in the Zoom Video SDK for Web, as the partner-built Zoom plugin's web reference describes. Called with no argument, `client.leave()` takes the caller out of the session and the other participants stay. Called with `true`, it ends the session for all participants, and only the host can do that.

```javascript
// Leave session (others stay)
await client.leave();

// End session for ALL participants (host only)
await client.leave(true);
```

The students' exit button uses the first call, and the second belongs to a leader who is the session's host.